**Newcomer question:** If I put `"amount": "20"` in a Claude Managed Agents budget, is that twenty dollars?

**Answer:** No, that is 20 cents. In session budgets (beta), `amount` is counted in US cents, so $20 is written like this:

```json
{
  "budget": {
    "type": "limit",
    "max_list_cost": { "amount": "2000", "currency": "USD" }
  }
}
```

The amount has to be a whole number of cents greater than zero, sent as a string with no leading zeros. Don't switch to a decimal to make the dollars explicit: `"25.00"` is rejected with a 400 error. Zero and negative amounts get the same 400, and so does any `currency` other than `USD`, the only one supported.